Conference organizers pay a flat fee per planning session for a scheduling assistant on Claude Sonnet 5. Sessions with distracted organizers cost noticeably more to serve than focused ones, which eats into the margin.

The cause is the duration chosen for prompt caching on the Claude API. A 5-minute entry expires during a long pause and must be written again. In Anthropic's 20-issue triage job on Claude Sonnet 5, at its cache-read price of $0.20 USD per million tokens, sessions cost:

| Turns paused | 5-minute | 1-hour |
| --- | --- | --- |
| None | $0.60 USD | $0.70 USD |
| 5% | $0.69 USD | $0.70 USD |
| 10% | $0.99 USD | $0.71 USD |

Switching to the 1-hour setting gave a nearly flat cost as pauses increased. The tradeoff was $0.10 USD more on a session with no pauses.